`skills/internal-comms/examples/3p-updates.md` is a file in anthropics/skills, Anthropic's public GitHub repository of skills for Claude. Skills are folders of instructions, scripts and resources that Claude loads dynamically to do specialized tasks better. This file belongs to the internal-comms skill and gives Claude instructions for writing a 3P update, a short team status report whose name stands for "Progress, Plans, Problems."